A product manager at a payroll startup has been promised a written plan for simplifying her company's collection of AI agents. She wants to know what the document will contain before she books time to review it.

With Anthropic's single-agent-loop-kit, the audit step has Claude fill in six sections of `single-loop/PLAN.md`:

- **Verdicts**: one line per agent with the reason and the evidence.
- **Glue**: the code that goes away as subagents fold, meaning they become skills or tools in the main agent.
- **Prompt notes**: what Claude noted in each prompt.
- **Worklist**: the changes as ordered checkboxes.
- **Open questions for owners**: conflicting rules, unclear ownership, tools that could return less.
- **Left as it is, and why**: the `keep` rows, subagents whose full handoff stays.

Two other sections, "Evals" and "Changes", are filled in after the audit.